Whenever Jamal, a teacher considering a career change, opens a chat with Claude, he pastes the same paragraph: please ask me questions first, and help me weigh both sides. Some days he forgets to include it.

Project instructions solve this. They are directions added to a Claude Project that shape how Claude engages with questions, and they apply to every chat in that Project. Jamal describes the conversational partner he needs only once.

He adds instructions such as: "Respond like a career counselor. When I express doubts, ask clarifying questions. When I propose ideas, help me think through the trade-offs." Each chat he starts in that Project then follows them. The back-and-forth refines both his plan and his own thinking about the decision.